**Which Zoom docs did the Zoom plugin's Meeting SDK Unreal Guide actually look at? I assume there's a big multi-page API reference behind it.**

The captured API reference is smaller than that. The Meeting SDK Unreal Guide, part of the partner-built Zoom plugin in Anthropic's knowledge-work-plugins repository, says that its API reference capture for the Zoom Meeting SDK's Unreal Engine wrapper is a single consolidated wrapper reference page.

For the rest of the documentation, the guide's validation snapshot says that coverage includes get-started, integrate, PKCE auth, error codes and a reference landing page. So setup, integration, authentication and errors each appear in the covered docs, while the wrapper's API was captured on one page.